`inference_data_privacy` is what an Admin API workspace request carries to set a workspace's External Storage or human review in a Claude Console organization. It is sent with either of these requests:

```
POST /v1/organizations/workspaces
POST /v1/organizations/workspaces/{workspace_id}
```

Doing so is a sensitive action, part of the group that changes where data is stored or how it is protected. Use an access token with the `org:admin` scope for it.